**Question:** We manage Claude Desktop through the Enterprise Admin Console. How do I keep idle sessions for one group, and what if I want it for everybody?

**Answer:** For one group, use a per-group permission policy for that group, set `chatSessionRetentionDays`, `taskSessionRetentionDays`, and `codeSessionRetentionDays` to `3650` in it, and rank it above the other policies those users have. Include all three keys: any key the policy omits leaves those users on the period they already had. For the whole organization, set the three keys to `3650` in the organization-wide settings, and also in every per-group permission policy that sets any of them. Users' own deletions and Claude Code's cleanup still continue either way.